**What `"type": "project_doc"` marks**

`"type": "project_doc"` labels a plain-text document attached to a claude.ai project, as reported by the Compliance API for Claude Enterprise organizations. Its MIME type is always `text/plain`, and its ID starts with `claude_proj_doc_`. Get project document content returns the text. The category is wider than documents that began as text: when claude.ai converts a document such as a Word file to text as it is added to a project, the result is also a `project_doc`.